After clicking "Connect" on her new MongoDB Atlas cluster, freelance developer Hana faces setup options for several language drivers and wonders how much of it she must copy for her news chatbot. For the Claude Cookbook tutorial "How to build a RAG system using Claude and MongoDB" (March 2024), the answer is one item: the cluster's URI, its connection string. Nothing else from that screen is required.

Hana saves the URI in Google Colab Secrets in a variable named `MONGO_URI`. She may also place it in a `.env` file or equivalent. The Python notebook reads the Colab secret like this:

```python
from google.colab import userdata

mongo_uri = userdata.get("MONGO_URI")
if not mongo_uri:
    print("MONGO_URI not set in environment variables")
```

If that message prints, the notebook found no value under `MONGO_URI`.